**Choosing between Zoom's two chat APIs by need**

Respecting a user's channel membership while posting as that user points to Zoom's Team Chat API. Handling slash command interactions while posting to a channel as a bot points instead to Zoom's Chatbot API. These two rules make up the decision checklist of the team-chat skill, which belongs to the partner-built Zoom plugin in Anthropic's knowledge-work-plugins GitHub repository.